**Q: Once the regulatory-legal interview wraps up, do I have to wait around for new rules to appear before I can tell if it's working?**

No waiting is required. At the end of setup, the cold-start-interview skill for the regulatory-legal plugin in claude-for-legal instructs Claude to make two offers. One is to index your policy library right away. The other is a first feed check that looks back over the last 30 days as a test, offered in these words: "Want to see what's happened in the last 30 days as a test?" Both are framed as offers for you to accept or decline.